Hamid's tool handler crashes when it calls `json.dumps` on MongoDB search results, and he also wants the blended search to report how strongly each hit ranked.

Both issues are handled by the projection stage in the Claude Cookbook's MongoDB Atlas recipe for Claude Managed Agents. A raw MongoDB `ObjectId` is not JSON-serializable, so the stage removes `_id` while keeping the configured fields:

```python
def _project_stage(with_score: bool = False) -> dict:
    proj: dict[str, Any] = {f: 1 for f in PROJECT_FIELDS}
    proj["_id"] = 0
    if with_score:
        proj["score"] = {"$meta": "score"}
    return {"$project": proj}
```

The vector, full-text and hybrid builders all end with this Python helper. Only the hybrid builder, which uses `$rankFusion` on MongoDB 8.0 or later, passes `with_score=True` and so adds a `score` field. The graph builder does not use the stage. Hamid lists his own fields in `PROJECT_FIELDS` and posts the projected results back as a `user.custom_tool_result`.